**Q: The Compliance API Activity Feed lists our CMEK change but no wrap or unwrap calls. Is it broken?**

That is the intended behavior. For customer-managed encryption keys (CMEK), the Compliance API Activity Feed reports changes to your CMEK configuration, and key operations don't appear in it. To see those operations, such as wrapping (encrypting) or unwrapping a data key, look at your cloud's audit log, which can record every operation Anthropic performs with your key. Some clouds require you to turn that logging on. Where that applies, the setup page for your key management service lists it as a prerequisite.